**Q: I defined subagents in the Claude Agent SDK. What's the mechanism Claude uses to call them, and does it relate to my auto-approve list?**

Claude invokes subagents, the separate agent instances that handle focused subtasks, through a tool named `Agent`. That name can go in the list of tools you auto-approve. In the Python SDK the option is `allowed_tools` on `ClaudeAgentOptions`:

```python
allowed_tools=["Read", "Grep", "Glob", "Agent", "Bash(npm test *)"]
```

The TypeScript SDK spells it `allowedTools` inside the `query()` options and takes the same array:

```typescript
allowedTools: ["Read", "Grep", "Glob", "Agent", "Bash(npm test *)"]
```

This list suits a setup with a read-only code reviewer and a test runner. Don't confuse it with the `tools` field on a subagent's definition, which sets the tools available to that subagent; listing a tool there doesn't pre-approve it.